Delegation is one of the four competencies of the 4D Framework in the Claude Academy course AI Fluency for Builders. Learners practice it by decomposing a customer problem across the builder's toolkit and deciding what role AI plays at each stage, including what to hand to AI and what judgment to keep for themselves. They also write acceptance tests that define done before a single line of code exists.